Thinking titles and progress updates are both ways to give a Claude app a status line, and they apply at different moments. Thinking titles are the choice for a status line while Claude thinks. Progress updates, the short notes that supported models such as `claude-fable-5-1` write on what they found and what comes next, cover the steps between tool calls. Showing progress updates is a Messages API beta: set `thinking.display` to `"updates"` and send `thinking-display-updates-2026-08-18` with each request.